**Most of our customers are on Claude Enterprise. Will sign-in with Claude on our connector cover them?**

It won't on its own. On the Enterprise plan, Claude shows the **How do you want to sign in?** dialog box, which holds the **Continue with Claude** option, only on your connector's test page. Enterprise users who add your MCP connector elsewhere don't see it, and without the dialog box people connect through your login page as usual.

To reach Enterprise organizations, support auto-connect as well. The sign-in option is still worth considering for other audiences, since the dialog box does appear for people on Free, Pro, Max, and Ultra plans and for Team members. It is in beta and is for remote connectors with a Verified directory listing.